**A 409 error when renaming a federation rule**

If renaming a workload identity federation rule through the Claude API produces HTTP 409, the identifier you chose is already in use in your organization. Pick a different slug, such as `prod-deploy-pipeline`, that sticks to lowercase characters, digits and hyphens and has at least 1 and at most 255 characters. Send it as `name` in the request body of Update Federation Rule, `POST /v1/organizations/federation_rules/{federation_rule_id}`.